`project_number` is the path parameter of the Claude API's beta Update Google-Managed Project Data Controls endpoint. It is a string that identifies the Google Cloud project whose encryption key and storage bucket controls are being updated. The value is the project's number, for example `123456789012`, and not the project ID. Filled in, the path looks like this:

```
POST /v1/organizations/providers/google/projects/123456789012/data_controls
```